**Okay, I'm stumped. I create my Zoom Video SDK client in the browser, grab the media stream right away so it's ready, then join, and my stream variable is undefined. What am I missing?**

The order is the problem. In the Zoom Video SDK for Web, `client.getMediaStream()` should be called only after `client.join()` completes; called earlier, the stream will be undefined. The video-sdk skill of the partner-built Zoom plugin, in Anthropic's knowledge-work-plugins repository, labels this "THE #1 MISTAKE" and contrasts the two orders:

```javascript
// WRONG - stream will be undefined!
const stream = client.getMediaStream();
await client.join(...);

// CORRECT - get stream after join
await client.join(...);
const stream = client.getMediaStream();
```

Move the `getMediaStream()` line below the join and keep the `await`, so the join has finished before you ask for the stream.